**Triage log: which of four Claude features can move to batch pricing?**

A team running several Claude features from a Go backend wants to cut spending. The Message Batches API (`POST /v1/messages/batches`, exposed in the Go SDK as `client.Messages.Batches`) charges 50% of standard Messages API prices, in return for asynchronous handling: submit now, fetch results after processing ends. Each feature was checked against that trade and against the list of things a batch request can't contain.

**Weekly receipt extraction from photos. Moves.** Vision works in batches, and a weekly report has no user waiting on it.

**Overnight evaluation suite with tool definitions and a cached prompt. Moves.** Tools and caching are among the many Messages API features that batches support. One condition applies: the tools can't be async tools. The wait tool is excluded, and so is `status` on a `tool_result`. The team confirmed that the suite uses neither.

**Live chat widget. Stays.** It sets `stream`, which a batch request can't do, and a person typing in a chat box can't wait for a batch to end.

**Monthly newsletter drafts. Moves after edits.** Timing is no obstacle, but the shared request builder adds `speed` and `fallbacks` to every call. Both are off limits in a batch request, so the batch path needs a builder that leaves them out.

The reviewer added one more item to the team's exclusion list, although no feature currently uses it: `max_tokens: 0` can't be set on a batch request either. The complete list reads `stream`, `speed`, `fallbacks`, `max_tokens: 0` and async tools.